Before a team plans to have Claude write investment memos from live platform data, it has two things to check. One is whether it already holds subscriptions or licenses with the data providers it wants to connect, such as S&P Global or Daloopa, because the financial data connectors may depend on them. The other is its Claude plan, since drafting memos through these connectors uses capabilities that are available to Claude Enterprise customers.